**Q: A teammate told me I always have to configure `awsPairs` before masked AWS keys work in the Claude Code sandbox. True?**

No. Claude Code automatically links `AWS_ACCESS_KEY_ID`, `AWS_SECRET_ACCESS_KEY`, and `AWS_SESSION_TOKEN` into a single AWS credential when you mask their whole values in `sandbox.credentials.envVars`. That link lets the sandbox proxy re-sign SigV4 requests.

The `sandbox.credentials.awsPairs` setting is unset by default, in which case only that conventional trio is paired. You need it when your credential lives in variables with other names, such as `MY_KEY_ID` and `MY_SECRET_KEY`, and it goes in user or managed settings.

Be careful about mixing the two approaches. As soon as a pair names any one of the conventional variables, your pair replaces the automatic pairing.